A game studio runs a nightly bug-triage agent that hands crash logs to a helper agent. A teammate archived the helper while tidying up, and triage has been silent since.

In Claude Managed Agents (beta, header `managed-agents-2026-04-01`), the helper is a subagent and the nightly job is a scheduled deployment, which starts sessions on a cron schedule. Once a subagent is archived, the next trigger records a failed run with `agent_archived_error` and pauses the deployment.

Recovery takes three steps, in order:

1. Update the triage agent so that the archived subagent is removed or replaced.
2. Update the deployment, passing the same agent ID in `agent`. This moves it to the agent's latest version. The step is needed because a deployment keeps its version when the agent changes.
3. Unpause, with `POST /v1/deployments/{deployment_id}/unpause` or the Python SDK:

```python
client.beta.deployments.unpause(deployment.id)
```

Triage resumes at the next scheduled occurrence.